**Can I trigger the cert renewal for our Helm-installed MCP tunnel right now instead of waiting for the schedule? Claude Enterprise, default install name.**

You can, provided the tunnel's setup component issued the server certificate. Create a one-off Job from the `mcp-tunnel-cert-renew` CronJob, wait for it, read its log, and remove it:

```bash
kubectl -n mcp-tunnel create job renew-now --from=cronjob/mcp-tunnel-cert-renew
kubectl -n mcp-tunnel wait --for=condition=complete job/renew-now --timeout=120s
kubectl -n mcp-tunnel logs job/renew-now
kubectl -n mcp-tunnel delete job renew-now
```

If the last setup run failed, run setup again before these commands. Once the renewal is done, delete each pod still in `Init`, which restarts it so the new certificate is put in use. An install with a different name uses that name wherever `mcp-tunnel` appears.